A freelancer has sending working in a client's Windows video app, but nothing happens on the other end, and he has no way to see whether the messaging link came up. In the Zoom Video SDK for Windows, command channel events arrive through a class derived from `IZoomVideoSDKDelegate`. The command channel is the SDK's path for custom data between participants. The delegate overrides `onCommandReceived` for incoming commands and `onCommandChannelConnectResult` for the channel's connection result. The Zoom plugin's example, in Anthropic's knowledge-work-plugins repository, forwards both to its `CommandHandler` class:

```cpp
void onCommandReceived(IZoomVideoSDKUser* sender, const zchar_t* strCmd) override {
    m_cmdHandler->OnCommandReceived(sender, strCmd);
}

void onCommandChannelConnectResult(bool isSuccess) override {
    m_cmdHandler->OnConnectResult(isSuccess);
}
```

`OnConnectResult` stores the value in `m_connected`, the connected flag, and prints whether the channel connected or failed. The freelancer can read that flag later with `IsConnected()`.